A shell command may hold characters that nobody can see on screen, such as a non-breaking space carried over by pasting or a line ending from Windows. Self-hosted Claude Managed Agents is cautious with invisible and control characters, since certain ones are able to hide text. If the agent's command was refused and you were never asked about it, tell the agent to express those characters as escape sequences. This denial applies to `bash` calls that are governed by the `always_ask` permission policy.